**`node_modules` in a Claude plugin directory plugin**

`node_modules` is not the way to include code in a plugin for the Claude plugin directory. An author who wants to avoid a package install ships the code inside the plugin in one of two forms: as source, or as a bundled file. Validation in the developer portal blocks a `node_modules` folder that sits beside `package-lock.json`, including for organizations with Verified status.